A support team has refined its Claude classification prompt and put guardrails in place, yet its routing scenario is complex enough that further improvement is needed. If the intent list is long (20+ categories), classifiers can be layered along a tree. Should tickets differ widely, relevant examples can be fetched by similarity. Where known ticket types get mislabeled, the prompt can address them directly. These options are the taxonomic hierarchy, vector database retrieval and edge-case handling, respectively.